An economics lecturer is preparing a course that covers crude markets one week and solar power the next. Before relying on a single research provider inside Claude, he wants to know whether its coverage is wide enough.

The Ask Analytics connector gives Claude access to Rystad Energy's analytics library, and that library spans several kinds of material: research reports, market insights, data commentary and forecasts. Its subject areas are oil and gas, power and renewables, supply chain, energy transition and macro. His crude week falls under oil and gas, while the solar week falls under power and renewables. To use the library through Claude he would need an active Rystad Energy subscription with the Ask Analytics entitlement.